**Can I overrule the server? It refused a call as `high_risk` under the `auto` policy in Claude Managed Agents, and I'd like to send `result: 'allow'` anyway.**

A confirmation cannot do that. Sending `user.tool_confirmation` for a call that the server already denied fails with a 400. Calls with `evaluated_permission === 'deny'` under `auto` never enter the confirmation flow: the agent gets an error tool result and the session continues, so no decision is left pending. The same holds when the reason code is `'indeterminate'` instead of `'high_risk'`.

The 400 also catches handlers that reply to every tool-use event regardless of its permission state. Restrict confirmations to events with `evaluated_permission === 'ask'`. Inside a TypeScript stream loop, after checking the event type:

```ts
if (event.evaluated_permission !== 'ask') continue // nothing to confirm
```